`/reload-plugins` is the Claude Code command to run inside an active session after you add a component, such as a skill, hook or MCP server, to a plugin. It makes Claude Code load the new component. Starting a new session has the same result. For a check of the component's file before it is loaded, go to the plugin directory in your shell and run:

```bash
claude plugin validate .
```